**I set a score in `variants[].metrics` in my hillclimb state, and the report shows a different number. Doesn't the variant-level value override the rows?**

Precedence runs the other way. In the hillclimb state schema (v2), which feeds the eval report `report.html`, `variants[].metrics` is only a fallback. It applies to metrics that never appear in any example's `scores`, such as a `train_score` pulled from `summary.json`. Once a metric does appear per row, the renderer ignores the per-variant `metrics` value for it, and the number you see is computed from `examples[].results`. If your metric id is present in any example's `scores`, that explains the difference. Reserve `variants[].metrics` for values that have no per-example data.